Effort levels, the output token limit and prompts each get a step in the Claude Opus 5.6 migration checklist for Messages API code. Test several effort levels, revisit your output token limit, and review your prompts. All three steps are unconditional: they apply to a move from Claude Opus 5.5, from any earlier Opus model on the checklist, or from Claude Sonnet 5 or later.